In a very large monorepo, Samir's approval code tries to grant access to thousands of folders in one reply. The code says yes, but the tool call is refused, with a message ending `updatedPermissions may hold at most 4096 updates, rules and directories in all.`

He has hit a limit in the Python Agent SDK. When a permission callback returns `PermissionResultAllow` with more than 4,096 items in `updated_permissions`, Claude Code treats the result as invalid and denies the tool call. Each `PermissionUpdate` object counts as one item, and so does each entry in its `rules` or `directories` list. One update with 4,096 directories therefore totals 4,097 and fails. Samir should count before returning and send 4,096 items or fewer.

```python
def count_items(updates):
    return sum(
        1 + len(u.rules or []) + len(u.directories or [])
        for u in updates
    )
```